The Access Transparency transparency log (beta) is kept separately for each organization, and child organizations are no exception. Every child has three things of its own: a log, an origin and a saved checkpoint. The origin is the log's fixed identifying string, `axt.anthropic.com/<your organization UUID>`. A checkpoint is a signed statement that commits to every entry so far through a Merkle tree hash. Reading the children's logs through the Compliance API with one parent-organization key leaves these three items distinct for each child.